A nonprofit's developer is automating grant-proposal drafts. The staff can point to one past proposal that everybody considers excellent, but nobody can list the qualities that make it work. His attempts at writing a checklist from scratch come out thin.

He needs that checklist because outcomes in Claude Managed Agents (beta) require a rubric: a markdown document of criteria that a grader uses to evaluate what the agent produces. The admired proposal is a good starting point for one.

1. Give Claude the known-good proposal as an example artifact.
2. Ask Claude to analyze what makes that content good.
3. Turn the analysis into a rubric, phrased as explicit, gradeable criteria.

This approach often produces better results than writing criteria with no example to start from. The finished rubric goes into the `rubric` field of a `user.define_outcome` event, either as inline text or as a file uploaded through the Files API.